**I only sent `hosts` when allowing example.com on a Claude Tag Bundle. What will `match` contain when I parse the response?**

The `match` object returned by the Claude API's beta Create Bundle Domain endpoint has five fields: `condition`, `hosts`, `methods`, `path_patterns`, and `ports`. A Bundle Domain is a Bundle's network rule, and `match` describes the requests it covers.

In the example response for an allow of `example.com`, `condition` is null, `methods` is `["GET", "HEAD", "OPTIONS"]`, and `ports` is `[443]`. Those methods and that port are the defaults for an allow. The `condition` field holds a CEL expression that requests must also fit. It is null when there is none, and this API cannot set it. Your parser should accept null for `methods`, `path_patterns`, and `ports`, where it means every method, path, or port.